A support lead for a podcast-transcript summarizer gets a question from a studio that pays for its own Claude usage through the app: who will hear about it when spending gets close to the monthly maximum? The app uses Linked billing (beta, part of Claude Platform OAuth), and Anthropic sends that notice. When spend reaches 80 percent of the app's spend cap, the monthly limit on what the app can bill that customer, Anthropic emails the members of the customer's organization who hold the Admin or Billing role. With a $200 USD cap, that point is $160. The same members get an email when the connection is made and another when the customer unlinks the app. The support lead can tell the studio that these messages go to its Admin and Billing members.